An account manager was once embarrassed by repeating the first answer she found in a chat thread, which turned out to disagree with the product docs. She wants research that keeps looking after the first hit.

The customer-research skill in Anthropic's customer-support plugin gives Claude that instruction directly: "Don't stop at the first result — cross-reference across sources." Claude is told to search systematically through five source tiers, meaning numbered groups of places to look:

1. Official internal sources
2. Organizational context
3. Team communications
4. External sources
5. Inferred or analogical sources

The search adapts to which tools are connected, so a team without a connected knowledge base or support platform works with what it does have. In her case, a chat finding from tier 3 would be cross-referenced with the other tiers, including official documents in tier 1.